Which thread of a multiagent run was the expensive one, and what did the entire run cost? Claude Managed Agents answers these questions from different places. For the first, read each thread's own `usage`, where `list_cost` and `active_seconds` cover only that thread. For the second, read the `usage` field of the session object or the `session.usage` event. Avoid deriving the second answer from the first, since adding per-thread costs will not reproduce the session's number, and the session's number is the one to trust.